**Models that support structured outputs**

Structured outputs, a stable Claude feature for responses that follow a JSON schema, are supported on these 20 models: `claude-fable-5-2`, `claude-mythos-5-2`, `claude-fable-5-1`, `claude-mythos-5-1`, `claude-fable-5`, `claude-mythos-5`, `claude-mythos-preview`, `claude-opus-5-6`, `claude-opus-5-5`, `claude-opus-5`, `claude-sonnet-5-6`, `claude-sonnet-5-5`, `claude-sonnet-5`, `claude-haiku-5-5`, `claude-haiku-4-5-20251001`, `claude-opus-4-8`, `claude-opus-4-7`, `claude-opus-4-6`, `claude-sonnet-4-6` and `claude-opus-4-5-20251101`. The list spans the Fable, Mythos, Opus, Sonnet and Haiku families.